Each way of deploying a self-hosted Claude Managed Agents server has its own route for repeating the migration behind risk detection's tables. Outside Kubernetes and Docker Compose, run `cma-server migrate`, then restart the servers. Kubernetes operators apply the change, and that step runs the migration. On Docker Compose, `docker compose up -d` comes first and `docker compose restart cma-server` second; keep the original `-f` options or `COMPOSE_FILE` value, and use a terminal free of `ANTHROPIC_`, `CMA_`, `SSL_CERT_`, and proxy variables. The sign that the migration is needed is `the database has not applied` in the startup log.